One earnings call should yield separate sets of bullets when tear sheets are written for separate audiences. A sales or business development reader is looking for strategic themes that open conversation angles; a banker is looking for margin trajectory and strategic commentary; an equity research reader is looking for segment-level performance and whether results beat or missed consensus. The S&P Global plugin's tear-sheet skill therefore bars recycling identical bullets between tear sheet types, in what it numbers as Content Quality Rule 12.